**Q: How long will Claude follow an MCP task in the cloud? Mine might take over a week.**

Seven days. MCP tasks, the long-running tool calls that an MCP (Model Context Protocol) server runs as jobs, have a seven-day tracking limit in Claude Code cloud sessions and claude.ai chats. The limit is on tracking, so the job can still be running on the server after it passes.

Your next step when Claude reports reaching the limit depends on where the task started. In a Claude Code cloud session, ask Claude to check the task again. In a claude.ai chat, ask Claude to find the outcome with the server's other tools.